**I opened the partner-built Zoom plugin in Anthropic's knowledge-work-plugins repo and there are a lot of skills. Where is a Zoom request supposed to start?**

It starts in the `zoom-general` skill. The partner-built Zoom plugin in the anthropics/knowledge-work-plugins GitHub repository is a Claude plugin for planning, building and debugging Zoom integrations, and it includes a reference file titled "Interview Answer: Routing with zoom-general". That file opens with this instruction: "Use `zoom-general` as the triage layer, then route implementation to specialized skills." Triage here means sorting a query before any building begins. `zoom-general` works out what kind of request has arrived, and the implementation goes to narrower skills such as `zoom-oauth`, `zoom-rest-api` or `zoom-meeting-sdk`.